**Receiving images from MCP tools with the Anthropic Python SDK**

An MCP (Model Context Protocol) tool result can hold images as well as text from Anthropic Python SDK version 2.23.0 onward, released on 2026-12-18. A loop over `mcp_tool_result` content that treats everything as text must now look at the type of each item, because the beta types allow either a text block or an image block there. To use the feature, replace any earlier MCP beta header with `mcp-client-2026-11-21`.